If a Mac user of Claude Desktop on 3P lands in the system browser instead of the broker's account picker while signing in to the local Microsoft 365 connector, check two things first. The Extensible SSO configuration profile may be missing, or the Entra app registration may lack the broker redirect URI. These are the usual sources of the browser fallback on macOS, where, under the default `auto` value of `microsoftAuthBroker`, a sign-in request rejected by the OS identity broker also triggers it.